"This is a beta tunnel" is a banner that changes what happens to a Claude Enterprise research preview MCP tunnel when a Tunnels API key could be exposed. A tunnel with that banner goes through the beta tunnel steps: an Owner revokes the Tunnels API keys, removes the custom connectors that point at the tunnel domain and archives the tunnel, and the Anthropic account team is contacted. Archiving is permanent. The response to the exposed key finishes with a check of each tunnel.